Grants, in the beta workload authorization grants feature of self-hosted Claude Managed Agents, are JSON Web Tokens (JWTs) with a short life. Your server signs each one, and the identity that it carries is an agent's, not a user's. The server then trades the grant at the authorization server that protects an MCP server, which is how it gets an OAuth access token for that agent.